**Building a deck you can present from Claude itself**

If you want a slide deck that you can revise and then present without leaving Claude, while keeping the option of a PowerPoint or PDF export, ask for one in a unified Claude conversation. The feature that makes these presentations is Claude Slides. Unified Claude, which combines chat and Cowork in one conversation, reaches Pro, Max, and Ultra plans, and Team or Enterprise plans once **Chat and Cowork unified** has been enabled.